**Q: Our writers keep mangling the capitalization of our product names and slipping in words we've banned. Will `/brand-review` look for that?**

Both problems fall under the Terminology and Language check in the `brand-review` skill from Anthropic's Marketing plugin, which applies when brand guidelines are configured. The check looks at whether product names, feature names and branded terms are used correctly, including their capitalization and formatting. It also looks for any "avoid" terms or phrases, which are the words a brand has chosen not to use. Two further questions round it out: whether preferred brand terms are used correctly, and whether the level of jargon is appropriate for the target audience.